# The webapp-testing Skill: Purpose and Contents

Skills are folders of instructions, scripts and resources that Claude loads dynamically to improve its performance on specialized tasks. Anthropic's anthropics/skills repository on GitHub contains a collection of them, each in its own folder with a `SKILL.md` file. One of these, defined in `skills/webapp-testing/SKILL.md`, is named webapp-testing. It describes itself as a toolkit for interacting with and testing local web applications using Playwright, and it covers four kinds of work: verifying frontend functionality, debugging UI behavior, capturing browser screenshots and viewing browser logs.

The central instruction is short: to test a local web application, Claude writes native Python Playwright scripts. Alongside that instruction the skill bundles a helper, `scripts/with_server.py`, which manages the lifecycle of servers and supports more than one server.

How Claude treats bundled scripts is governed by a firm rule. It is told to run them with `--help` first to see their usage and then to call them directly as black boxes. Reading a script's source is allowed only after Claude has tried running it and found that a customized solution is absolutely necessary. The skill's reason is that these scripts can be very large, so reading them would pollute the context window.

Three reference scripts in the skill's `examples/` folder show common patterns:

- `element_discovery.py` demonstrates discovering the buttons, links and inputs on a page.
- `static_html_automation.py` demonstrates using file:// URLs for local HTML.
- `console_logging.py` demonstrates capturing console logs during automation.